**Combining semantic and keyword rankings in one server-side query**

An agent can get results ranked by both embedding similarity and keyword match without merging lists in client code and without a second round-trip to the database. In the Claude Cookbook's MongoDB Atlas example for Claude Managed Agents, MongoDB executes a vector pipeline and a full-text pipeline on the server and joins their rankings with reciprocal rank fusion. The stage responsible is `$rankFusion`, available only on MongoDB 8.0+, and the Python function wrapping it is `build_rank_fusion_pipeline`. Its arguments are the vector `qvec`, the text `query` and the result count `k`:

```python
coll.aggregate(build_rank_fusion_pipeline(qvec, query, k=3))
```